The browser use tool lets Claude read and act on a web page itself, and it needs no full desktop. That makes it a closer fit than computer use when a task stays inside web pages. Computer use, the Messages API feature in which Claude looks at screenshots of a desktop and decides what to click and type, is for software that has no API, command line or MCP server (a service offering its functions to Claude as tools).